Grasp is a connector listed in the Claude marketplace. Its listing sums up its purpose in one line: "Find, screen and analyse private-market opportunities." Once added to Claude, Grasp lets a user do that work from within Claude, through a set of tools whose names begin with `grasp_`, such as `grasp_get_company` and `grasp_query_table`. The listing describes Grasp as bringing a private-market database of companies, buyers and deals into Claude.